How long you want Claude Code to stop offering a language server plugin determines which answer to give in the **LSP plugin recommendation** dialog. To postpone the decision so that a future session can ask again, press **Esc** or pick **Not now**. To silence the offer for the named code intelligence plugin alone, pick **Never for this plugin**. To stop seeing the dialog in all languages, pick **Disable all LSP recommendations**.